Priya builds an internal tool server for her company's support desk. One of her tools looks up customer accounts, and it has two kinds of callers: a model chatting with support staff, and a script that needs every field. She does not want to write the tool twice.

The mcp-builder skill's Node/TypeScript MCP Server Implementation Guide (SDK v2), in the anthropics/skills GitHub repository, handles this with one argument. The tool accepts `response_format`, and the caller picks the shape of the output. Markdown is the default, meant as readable text for the model, and JSON is the alternative for programmatic use. The guide's input schema declares it like this:

```typescript
response_format: z.enum(ResponseFormat).default(ResponseFormat.MARKDOWN)
  .describe("'markdown' for readable text, 'json' for structured data")
```

Because the field has `.default()`, the model can leave it out and get Markdown, while the script passes `'json'`.